**Worked example: tiering 35 candidates**

Suppose a banker is preparing for a sell-side mandate, an engagement on behalf of a seller. That is one of the uses named for the buyer-list skill in the Investment Banking plugin of Anthropic's anthropics/financial-services repository, alongside building a buyer universe and evaluating potential partners. The skill identifies strategic and financial buyers, assesses fit and prioritizes outreach. In this hypothetical case, research has produced 35 candidates, and three need a closer look.

- Candidate A is a direct competitor. The skill calls for an antitrust check on such buyers and a flag if regulatory issues might arise.
- Candidate B just completed a deal in the space. According to the skill, such a buyer is either hungry for more or tapped out, which is why recent M&A activity gets researched.
- Candidate C is a fund near the end of its investment period. The skill advises looking at fund vintage and deployment pace, because a fund in that position may be more motivated.

One split that respects the skill's ranges is 8, 12 and 15. Eight buyers go in Tier 1 (range 5-10: highest strategic fit, proven acquirers, clear rationale, contacted first). Twelve go in Tier 2 (range 10-15: good but less obvious fit, second wave). Fifteen go in Tier 3 (range 10-20: lower probability, contacted if the process needs broadening).

The resulting Excel workbook has tier-sorted tabs for strategic buyers and financial sponsors, contact mapping for the eight Tier 1 names, and totals by tier and by type. A one-page buyer universe summary accompanies it for the pitch or engagement letter.